The Google Drive connector, by default, lets Claude search and read your files without asking once it is connected. Changes, such as creating a file or sharing one that Claude created, depend on three settings. **Permission mode** appears in the message box in some conversations, **Tool permissions** are set on the connector's page, and each scheduled task has its own approval mode. If you want to approve every change yourself, check these settings before you ask Claude for a change.